Ravi drafts long product manuals and has written a loop that checks why a response ended, sends a follow-up request and glues the pieces together. The Anthropic Ruby SDK has a beta component that replaces this loop: `Anthropic::BetaAutoResumeMiddleware`. It finishes turns that stop early, so a single call returns the whole turn.

The middleware acts when a response stops at `max_tokens`, at the server timeout or at `pause_turn`. In each case it sends another request that continues where the response stopped. It is installed on the client:

```ruby
client = Anthropic::Client.new(middleware: [Anthropic::BetaAutoResumeMiddleware.new(max_resumes: 3)])
```

With `max_resumes: 3`, one turn is resumed at most three times, and a turn that reaches the limit is returned as it is. The API does not resume every request, for example one with a small `max_tokens`, so an unfinished answer remains possible.